The NIH/FDA clinical protocol template in Anthropic's clinical-trial-protocol skill (anthropics/healthcare repository) directs authors of Section 8.3, Adverse Events and Serious Adverse Events, to consider the risks of the study intervention and to review and reference the applicable information about it. The materials it names are the Investigator's Brochure (IB), the package insert, device labeling, the literature, and other sources that describe the study intervention, meaning the drug, biologic or device under study.